# Decision guide: does your spreadsheet task fit Claude in Excel?

Claude in Excel is a sidebar inside the spreadsheet, where Claude reads your data and changes the workbook through conversation. The questions below help match it to a job.

**Do you have to understand a workbook that someone else made?**
This is a core use. Ask Claude in Excel how the tabs connect, and it maps the structure: which schedules tie to each other, where data flows, and what feeds into what. A typical case is a multi-tab ASC 606 revenue recognition model that you inherit during an audit or acquire in a transaction.

**Is your model about something other than revenue recognition?**
It still fits. The approach applies to any multi-sheet model in which you need to do one of three things:

- understand the structure
- catch problems
- extend what is already built

Budgets, forecasts and audit workpapers are all examples.

**Do you need a chart from the data?**
Describe the visualization in words. Claude in Excel builds the chart and, when necessary, creates helper tables, which are supporting tables that the chart draws on. One example is a waterfall chart of the Q3 deferred revenue rollforward, running from the beginning balance through bookings, revenue recognized and adjustments to the ending balance. If the first version isn't right, Claude will rebuild it.

**Do you want the work done in the file itself?**
Because Claude in Excel operates directly in the spreadsheet, the explanations come from the workbook's own data and the changes are made in that workbook.